**Code review: a tool search request in which everything is deferred**

This pull request uses the Anthropic Python SDK and the tool search tool, which lets Claude find tools on demand. Setting `defer_loading` keeps a tool out of the context until a search discovers it.

```python
import anthropic

client = anthropic.Anthropic()

response = client.messages.create(
    model="claude-opus-5-6",
    max_tokens=2048,
    messages=[{"role": "user", "content": "Find files that mention invoices."}],
    tools=[
        {
            "type": "tool_search_tool_regex_20251119",
            "name": "tool_search_tool_regex",
            "defer_loading": True,
        },
        {
            "name": "search_files",
            "description": "Helper",
            "input_schema": {
                "type": "object",
                "properties": {"q": {"type": "string"}},
                "required": ["q"],
            },
            "defer_loading": True,
        },
    ],
)
print(response)
```

**Blocking: no tool loads up front.** At least one tool must remain non-deferred, and the search tool itself should never carry the flag. Change the first entry to:

```python
{"type": "tool_search_tool_regex_20251119", "name": "tool_search_tool_regex"},
```

**Should fix: the tool offers little to match.** The search reads four things: tool names, tool descriptions, argument names and argument descriptions. "Helper" and `q` say nothing about the tool's purpose. Use "Search through files in the workspace" as the description and rename the argument to `query`.

**Should fix: the call is never carried out.** When `claude-opus-5-6` discovers `search_files` and calls it, the response ends with `stop_reason: "tool_use"`. Printing the response is not enough. The application has to run the tool and send back a `tool_result`, exactly as it would for a tool that was never deferred.

**Correct as written.** The deferred tool is an ordinary definition (`name`, `description`, `input_schema`) with `"defer_loading": True` added, and it is sent in full in `tools`. As more tools are added, every definition must go in that array, deferred ones included.